**Credentials for a message thread**

A message thread (beta), a conversation that the Claude Messages API stores briefly, should be continued by the same caller that created it. When a continue request arrives from a different organization, workspace, user or service account, it can fail with a 404 and `error.details.error_code: "thread_not_found"`. Keep one API key and one workspace for the whole thread. On Claude Platform on AWS, also keep the same IAM role or user throughout.